**We have a crontab entry on an old server that calls a script to start an agent job each night. That server is being retired. Is there a built-in replacement?**

Yes. Claude Managed Agents, which is in beta under the `managed-agents-2026-04-01` header, has a feature for recurring work called scheduled deployments. A scheduled deployment runs your agent on a recurring cron schedule. In Managed Agents terms, the agent is the configuration that bundles the model, system prompt, tools, MCP servers and skills. For a job like your nightly run, where the trigger is the clock, scheduled deployments are the feature to set up. The guide is at https://platform.claude.com/docs/en/managed-agents/scheduled-deployments.